The verbs that Claude Code displays during a running turn can be extended or swapped out with `spinnerVerbs`. The tips that rotate in the spinner are handled by `spinnerTipsOverride`, which either mixes in tips you wrote or substitutes them for the built-in set. For a line below the prompt that is rendered by a command of your own, the key is `statusLine`. These keys are valid in `~/.claude/settings.json`, `.claude/settings.json`, `.claude/settings.local.json` and an organization's managed settings.